"Build real understanding instead of memorizing answers" is one of the aims that Kuliko states for its Claude marketplace plugin, alongside mastery in place of shortcuts. The two learning methods it names as a foundation are active recall (pulling an answer from memory) and spaced repetition (returning to material at spaced intervals). The plugin whose listing makes these claims is Kuliko AI.